Priya runs training for a logistics firm and keeps a spreadsheet of links to Claude lessons that colleagues have forwarded to her. The sheet has duplicates, and she suspects whole topics are missing. She would rather browse one complete catalog than keep patching her own.

Claude Academy, at academy.claude.com, already has that catalog. The site gathers three kinds of material: use cases, tutorials and courses. Its page titled "All resources", at academy.claude.com/all, lists every one of them in one place, 331 resources in total. Course entries there show a short description, the number of lessons, any quizzes and the length. "Claude 101", for example, appears as 13 lessons, 1 quiz and 2.5 hours. Priya can open academy.claude.com/all, pick what suits each team, and share that single address instead of her spreadsheet.